An application that presents results from Claude's web fetch tool to end users falls into one of two cases. If it reworks the API output first, whether by reprocessing it or merging it with its own material, consultation with the developer's legal team guides how attribution is displayed. If it passes the output through unchanged, it should show references to the original source. Those references are citations, which web fetch enables with `"citations": {"enabled": true}`.